The Zoom Meeting SDK for Linux has key features that the `meeting-sdk/linux` skill of the partner-built Zoom plugin (anthropics/knowledge-work-plugins) lists. They include headless operation without a GUI for Docker and server deployments, a GLib event loop that handles async callbacks, pre-built Dockerfiles for CentOS and Ubuntu, and PulseAudio virtual devices for audio in headless environments. The list also covers programmatic breakout room management, sending and receiving in-meeting chat, and control of local, cloud and raw recording.